# Pre-launch checklist for a feature built on Claude web search

Run through these checks before shipping a Messages API integration that includes the `web_search` tool.

**Organization setting.** Open Settings > Capabilities in the Claude Console (platform.claude.com/settings/capabilities). Web search is on for an organization until an administrator turns it off there, and the same page lets an administrator narrow the domains it searches. When it is off, the whole request is rejected with a 400 `invalid_request_error` stating that web search is not enabled. No search result carrying an error code comes back, so code that inspects only result blocks misses this failure.

**One domain list.** Confirm that the tool has `allowed_domains` or `blocked_domains` and never the pair. Sending both produces a 400 error. Pay attention to code that merges defaults with per-customer settings, since it can end up setting each field.

**Domain format.** Strip schemes from every entry. `example.com` and `example.com/blog` have the right form: a bare domain, optionally followed by a path.

**Location values.** If `user_location` is built from profile data, check that `country` is a two-letter ISO 3166-1 alpha-2 code such as `US`. The API answers an unsupported code with a 400 error. `timezone` takes an IANA time zone ID such as `America/Los_Angeles`.

**Version match.** If the tool sets `response_inclusion`, the parameter that controls how search results consumed by a completed code execution call show up in the same response, `type` must be `web_search_20260318` or later. Leaving the parameter out gives `"full"`.

A definition that passes the domain and location checks:

```json
{
  "type": "web_search_20250305",
  "name": "web_search",
  "allowed_domains": ["example.com/blog"],
  "user_location": {"type": "approximate", "country": "US"}
}
```